**Orchestrating agents can't be listed under other agents**

An agent in Claude Managed Agents that already coordinates others, meaning its definition has `multiagent` set, can't be placed under a second agent. It is ineligible both as that agent's subagent and as an entry in that agent's `workflows.predefined_agents`. It can, however, name itself in either of its own lists, using `{"type": "self"}`, and reading the configuration back shows its own `id` and `version` there. This beta behavior concerns the `multiagent_20261001` type, which Amazon Bedrock lacks.

```json
{
  "multiagent": {
    "type": "multiagent_20261001",
    "workflows": {
      "type": "enabled",
      "predefined_agents": [{ "type": "self" }]
    }
  }
}
```